**My Mac laptop has no Home or Page Down key. How do I use Claude artifact shortcuts that need them?**

*Also, pressing F6 doesn't act like a function key for me.*

Hold Fn to get the keys that a Mac laptop's keyboard doesn't have. Fn+Left arrow is Home, Fn+Right arrow is End, Fn+Up arrow is Page Up, and Fn+Down arrow is Page Down. If your top row of keys is set to brightness and volume, hold Fn for function keys as well, as in Fn+F6 or Fn+Shift+F10. Separately, some browsers keep F6 for their own toolbars, so Claude Docs, Claude Slides, and Claude Design also accept Cmd+F6 on a Mac.